**Runtime checks and fallback UI for Zoom share features**

Share features in a Zoom Video SDK app built with React Native should sit behind capability checks made at runtime, with a fallback UI in place. The advice exists because some share paths and features are explicitly marked as not supported in the crawled React Native share docs. It is one of six items on the "Deprecated and Contradictions" troubleshooting page, which belongs to the partner-built Zoom plugin in the anthropics/knowledge-work-plugins repository.